The AI platform at Alter Domus, a private markets fund administrator, is built on Claude and runs on Amazon Bedrock, according to Anthropic's customer case study, which lists AWS as the partner. The company's rationale for adopting AI was to let Claude process more of the documentation so that its experts could spend more of the day on clients.